# How to show status banners and compaction markers with the TypeScript Agent SDK

An application built on the TypeScript Agent SDK receives `system` messages alongside the conversation. Two subtypes can be shown in a chat transcript view.

**1. Handle `informational` messages.** `SDKInformationalMessage` is a generic text banner. It carries warnings, notices and other non-error status lines from Claude Code, and hook feedback such as the block reason from a `UserPromptSubmit` hook. Render `content` as plaintext, styled by `level`, which is `"info"`, `"notice"`, `"suggestion"` or `"warning"`.

**2. Expect hook prefixes.** From Claude Code v2.1.227, the `systemMessage` that a hook returns can arrive as one of these banners. Every line then starts with the hook's name, for example `PostToolUse:Bash says:`.

**3. Check the optional `tag`.** A warning tagged `settings_not_in_effect` (TypeScript Agent SDK v0.3.330 or later) means that some settings from your app, or from a user, project or local file, didn't load or were skipped. The steps to follow are in `content`. Some invalid values produce no such warning.

**4. Mark compaction.** `SDKCompactBoundaryMessage`, with `subtype: "compact_boundary"`, indicates a conversation compaction boundary. Its `compact_metadata` holds `trigger`, either `"manual"` or `"auto"`, and the number `pre_tokens`.

```typescript
import { query } from "@anthropic-ai/claude-agent-sdk";

for await (const message of query({ prompt: "Hello" })) {
  if (message.type !== "system") continue;

  if (message.subtype === "informational") {
    console.log(`[${message.level}] ${message.content}`);
    if (message.tag === "settings_not_in_effect") {
      console.log("Some settings did not load or were skipped.");
    }
  } else if (message.subtype === "compact_boundary") {
    const { trigger, pre_tokens } = message.compact_metadata;
    console.log(`Compacted (${trigger}), pre_tokens=${pre_tokens}`);
  }
}
```